**Deciding on a budget for a Claude Managed Agents session**

Session budgets are an optional part of Claude Managed Agents, which is in beta (header `managed-agents-2026-04-01`). A budget makes the platform stop issuing new model requests once the session's list cost, its consumption priced continuously at public list rates, reaches an amount you choose. The situations below cover the common choices.

**You might want a cap later but aren't sure yet.** Decide before creating the session. A session that starts without a budget can't be given one; the attempt fails with a 400 error. Starting with a cap keeps your options open, because you can change it or remove it whenever you like.

**Your sessions are started by a deployment.** Put the budget on the deployment. It accepts the same budget and applies it to each session it starts.

**Your organization has negotiated discounts.** Choose the number in list-price terms. The discount doesn't slow the approach to the cap, because only the list-price total is compared against it. Your billed spend might end up lower than the cap.

**You need a figure that is never exceeded.** Leave headroom. Up to one model request per thread can land past the cap, along with the searches and running time from that request's tool calls.

**A task may turn out to deserve more money.** A cap doesn't force you to start over. Changing the amount, which is written in US cents (`"500"` is $5), or removing the budget resumes the work that the budget paused.